A wealth adviser reading a stock report keeps flipping to the back to find the picture that matches the paragraph he is on, past several pages of unbroken text.

The layout rules in Task 5 (Report Assembly) of the initiating-coverage skill are written against that arrangement. The skill belongs to the equity-research plugin in Anthropic's anthropics/financial-services repository, and its Task 5 reference requires the following:

- Every page has both text and visuals.
- Page density targets 60-80%.
- Charts are inserted every 200-300 words.
- Charts are interspersed through the text, not grouped at the end.
- Each chart sits immediately after the paragraph that discusses its topic.
- Charts are embedded in the document, not merely referenced.

Sparse pages, charts grouped at the end and charts not embedded each appear on the reference's list of common pitfalls.